**One hard question in the middle of easy work. Do I have to change effort up and back down?**

No. In Claude Code, include the word `ultrathink` in that one prompt and leave the effort setting alone. Effort, which you change with `/effort`, is the main control for how long Claude thinks, but changing it isn't needed when only the next message calls for deeper thinking.

Say you've been making routine edits and hit one tricky point:

```
ultrathink: can these two requests update the same counter at once?
```

The `ultrathink` keyword is meant for this case, a single difficult question surrounded by otherwise routine work.